The `<±X>` slot in a hill-climbing analyzer's prompt holds the approximate noise floor on the target metric, meaning the score movement that chance can produce. The analyzer is the subagent that proposes the next change to a Claude-powered app being improved against a fixed eval. Its prompt includes a line of this shape:

```
The noise floor on <metric> is about <±X>
```

With that value, the analyzer compares the most a fix could gain against the floor. If even a full fix would land inside it, the analyzer says so and proposes no change.